**Q: Once a Claude Managed Agents session exists, which part of the Java client lets me inspect or change the things mounted on it?**

Go through `client.beta().sessions().resources()`. In the Anthropic Java SDK, that beta namespace handles the resources of an existing session, such as mounted GitHub repositories. Calling `list(session.id())` returns the session's resources. Calling `update(resourceId, params)` changes one of them, for example by replacing a GitHub repository's authorization token.

```java
var listed = client.beta().sessions().resources().list(session.id());
var repoResourceId = listed.data().get(0).asGitHubRepository().id();

client.beta().sessions().resources().update(repoResourceId, ResourceUpdateParams.builder()
    .sessionId(session.id())
    .authorizationToken("ghp_your_new_github_token")
    .build());
```

The two methods take different IDs up front: `list` receives the session's ID, whereas `update` starts with the resource's ID. This snippet assumes the repository is the first resource in the list.